OpenTelemetry export is a way to monitor Claude Cowork activity. In a Claude Enterprise organization with a customer-managed encryption key (CMEK), this export is off for Cowork sessions in the cloud. Within the unified Claude experience, which brings chat and Cowork together, the restriction includes cloud runs of scheduled tasks and the part of a chat that runs in the cloud.